# Worked example: the `claude-vertex` job in `.gitlab-ci.yml`

This job runs Claude Code in GitLab CI/CD (beta, maintained by GitLab) on Google Cloud's Agent Platform, authenticating with Workload Identity Federation.

```yaml
stages:
  - ai

claude-vertex:
  stage: ai
  image: gcr.io/google.com/cloudsdktool/google-cloud-cli:slim
  rules:
    - if: '$CI_PIPELINE_SOURCE == "web"'
  id_tokens:
    GITLAB_OIDC_TOKEN:
      aud: https://gitlab.example.com
  before_script:
    - apt-get update && apt-get install -y git && apt-get clean
    - curl -fsSL https://claude.ai/install.sh | bash
    - export PATH="$HOME/.local/bin:$PATH"
    - printf "%s" "$GITLAB_OIDC_TOKEN" > /tmp/oidc_token
    - |
      cat > /tmp/cred.json <<EOF
      {
        "type": "external_account",
        "audience": "//iam.googleapis.com/${GCP_WORKLOAD_IDENTITY_PROVIDER}",
        "subject_token_type": "urn:ietf:params:oauth:token-type:jwt",
        "token_url": "https://sts.googleapis.com/v1/token",
        "credential_source": {
          "file": "/tmp/oidc_token"
        },
        "service_account_impersonation_url": "https://iamcredentials.googleapis.com/v1/projects/-/serviceAccounts/${GCP_SERVICE_ACCOUNT}:generateAccessToken"
      }
      EOF
    - export GOOGLE_APPLICATION_CREDENTIALS=/tmp/cred.json
    - gcloud auth login --cred-file=/tmp/cred.json
    - gcloud config set project "$GCP_PROJECT_ID"
  script:
    - /bin/gitlab-mcp-server || true
    - >
      CLOUD_ML_REGION="${CLOUD_ML_REGION:-us-east5}"
      claude
      -p "Task: ${AI_FLOW_INPUT:-'Review and update code as requested'}"
      --permission-mode acceptEdits
      --allowedTools "Bash Read Edit Write mcp__gitlab"
      --debug
  variables:
    CLOUD_ML_REGION: "us-east5"
    CLAUDE_CODE_USE_VERTEX: "1"
    ANTHROPIC_VERTEX_PROJECT_ID: "$GCP_PROJECT_ID"
```

**Installation.** The base is the slim Google Cloud CLI image, with git added through apt-get. Claude Code's install script puts `claude` in `~/.local/bin`, a directory missing from this image's PATH, so the `export PATH` line is necessary.

**Credentials.** The job stores GitLab's OIDC token in `/tmp/oidc_token` and writes `/tmp/cred.json`, an `external_account` configuration whose `credential_source` sends Google's auth libraries to that token file. Exporting `GOOGLE_APPLICATION_CREDENTIALS` hands the configuration to Claude Code by way of Application Default Credentials. The two `gcloud` commands log the CLI in with the same file and select the project.

**Execution.** The rule limits the job to pipelines whose source is `web`. The script first runs `/bin/gitlab-mcp-server`, with `|| true` so a failure there doesn't stop the job. It then calls `claude` with the task from `AI_FLOW_INPUT`, or with "Review and update code as requested" when none is supplied. The allowed tools are `Bash`, `Read`, `Edit`, `Write` and `mcp__gitlab`, under the `acceptEdits` permission mode.

**Variables.** `CLAUDE_CODE_USE_VERTEX` is `"1"`, the region is `us-east5`, and `ANTHROPIC_VERTEX_PROJECT_ID` takes its value from `GCP_PROJECT_ID`.